**Most portable API for a translation feature**

*I'm writing a German-to-Korean translation feature that customers will deploy on whichever Claude platform they already have. Which API is the safe common denominator?*

Build on the Messages API. It is the only API with Claude's multilingual support listed on every supported platform: the Claude API, Claude Platform on AWS, both variants of Claude Models on Google Cloud (Anthropic managed and Google managed), Amazon Bedrock, Amazon Bedrock (bedrock-runtime), and Microsoft Foundry.

Managed Agents has narrower reach. It is listed for multilingual support on just three: the Claude API, Claude Platform on AWS, and Claude Models on Google Cloud (Anthropic managed).

For the translation itself, name both languages in the system prompt:

```
Translate the user's message from German to Korean. Respond with only the translation.
```